**Q: Which plans include Claude Code Remote Control? I assumed my API key would be enough.**

An API key won't do it, because Remote Control doesn't support API keys. The feature, which lets you continue a local Claude Code session from claude.ai/code or the Claude mobile app, comes with Pro, Max, Ultra, Team and Enterprise subscriptions. Team and Enterprise have one extra step: an Owner has to switch on the Remote Control toggle in the Claude Code admin settings at claude.ai/admin-settings/claude-code before anyone can use it. If you are on one of those two plans and aren't an Owner, ask one to enable it.